Between a morning clinical shift and an afternoon lecture, nursing student Aisha has about fifteen free minutes. She has been putting off the last part of "AI Fluency for students" on Claude Academy because she assumed that it needed a clear hour at her desk.

The listed time says otherwise: Claude Academy shows the course's final quiz as taking 6 minutes. That fits inside her break with room left over. In that slot she answers 8 questions covering the 4D Framework, using AI as a learning partner and in career planning, and what being the human in the loop means. The pass mark is 80% or higher, so Aisha does her reviewing the night before and saves the short gap for the quiz itself.